Quick entry, the small Claude window that the Claude desktop app opens over the current app, accepts spoken input on a Mac. After turning the option on in Settings, press Caps Lock, talk, and then press Caps Lock again. Voice and dictation themselves work on the web, on a phone, and in the desktop app, with one exception: dictation isn't available on Linux yet, where the desktop app is in beta.